Consider two Claude Enterprise MCP tunnels: one still runs a `3.0.0-alpha` chart, and the other moved from alpha to release 3.0.0. Their upgrade procedures differ (alpha-release upgrade for the former, regular upgrade for the latter), yet their pages in **Organization settings > Tunnels** show the same indicator. What they share is "Use connect tokens for this tunnel" or a **Beta token**, which therefore narrows the starting point to two candidates without choosing between them.